A crossword publisher's developer exports a setting in the morning to tag a few command-line calls with a team label. That afternoon, in the same terminal window, a coding session and a puzzle-generation program are about to start. Will they be tagged as well?

They will. `ANTHROPIC_CUSTOM_HEADERS`, the environment variable that adds HTTP headers to the `ant` CLI's requests to the Claude API, is not exclusive to `ant`. Once exported, it reaches other programs in that terminal that read it, including Claude Code and programs that use the SDK, and they send those headers too. Setting it in front of a single command avoids the export:

```bash
ANTHROPIC_CUSTOM_HEADERS="X-Team: docs" ant --debug models list
```

The `--debug` flag prints the request and response to stderr, showing the headers that the command sends. The variable needs the latest `ant`, and the CLI ignores it on Claude Models on Google Cloud (Anthropic managed).